The owner of a fitness scheduling startup suspects that a former contractor copied the credential for an early private link between Claude and the booking servers. The settings page has no banner and no **Beta token**, only something labeled **Tunnel token**.

A research preview MCP tunnel in claude.ai looks this way when the organization doesn't have access to MCP tunnels. The leak response is then chosen by what the page lets you do with that token:

* If you can show its value, use the steps for a tunnel marked "This is a beta tunnel": revoke the Tunnels API keys, remove the connectors, archive the tunnel permanently, and notify Anthropic.
* If you can only rotate it, use the steps for a **Beta token**, under which an Owner rotates an exposed token and contacts the Anthropic account team.